To see how an RBAC group's visibility policy changed, compare the before and after states in the compliance activity feed of the Claude Compliance API (`GET /v1/compliance/activities`). The earlier policy appears in `previous_policies` and the resulting policy appears in `policies`. Both arrays are optional, so code that reads them should handle their absence. The group itself is identified by `group_id`, and the activity holding all three fields is `group_visibility_updated`.